Being an administrator of the Azure subscription was not enough for a developer at a moving company, who stalled partway through giving a box-count estimator keyless access to Claude.

Workload Identity Federation with Microsoft Entra ID, which exchanges an Entra token for a Claude API access token, touches three systems, and each needs its own permission:

- **Azure subscription:** permission to assign managed identities, or to configure Entra Workload Identity if the workload runs on Azure Kubernetes Service (AKS).
- **Microsoft Entra tenant:** permission to create one app registration and its service principal, which together serve as the shared Claude API audience.
- **Claude Console:** permission to create service accounts, federation issuers and federation rules for the Anthropic organization.

The tenant permission blocks everything when it is missing, because Entra issues tokens only for an audience that exists in the tenant.